Two new items appear in the backlog of a developer who builds scheduling software for a veterinary supplies wholesaler. Both come from the sales director, who wants "a little window where I can ask Claude to help word my emails" and suggests the developer spend a sprint building it.

The request needs no development work. For chatting with Claude, the place to go is claude.ai, at https://claude.ai, and the developer can reply to the ticket with that link.

It helps to tell the director how the addresses differ. The site claude.ai is for people who want a conversation with Claude. The Claude Console at https://platform.claude.com/ is for crafting and testing prompts in a browser, and the Claude API with its SDKs is for integrating Claude into an application, such as the scheduling software. If the director has questions along the way, Anthropic's support team is at https://support.claude.com/.